**Claude Security scan project activity types**

The Compliance API activity feed covers Claude Security scan projects with these types:

- `claude_security_scan_project_asset_added`, `claude_security_scan_project_asset_removed`: a repository joined or left the project.
- `claude_security_scan_project_asset_updated`: a repository's scan settings, such as its branch or directories, changed.
- `claude_security_scan_project_ownership_transferred`: ownership passed to a member of the organization.
- `claude_security_knowledge_document_created`, `claude_security_knowledge_document_deleted`, `claude_security_knowledge_document_updated`: one of the project's knowledge documents, such as its threat model, was created, deleted or changed.
- `claude_security_knowledge_document_version_restored`: an earlier version was written back as the document's newest version.